**Mistyped model or lost conversation?**

Both can produce a 404 from the Claude Messages API, and only one is fixed by resending history. An unknown model has nothing to do with server-held conversations. The case to recover from is the one marked:

```
error.details.error_code: "thread_not_found"
```

There, take every message from local storage, add `system` and `tools` back, send it all with `"thread": {"type": "create"}`, and use the resulting response `id` as the next `previous_message_id`. Message threads (beta) call this procedure a replay.